**Moving a file download from one platform to another**

Porting a Claude file download between platforms means changing the base URL and the authentication while keeping the path ending `/v1/files/{file_id}/content` and the header `anthropic-version: 2026-10-21`. Microsoft Foundry takes an `api-key` header. Claude Platform on AWS uses SigV4 signing plus session token and workspace ID headers. Google Cloud (Anthropic managed) puts the project and workspace ID in the path and uses a gcloud bearer token. The Claude API at `api.anthropic.com` takes the API key as a bearer token. On all four, the operation is the beta Files API's Download File endpoint.